**Test plan for a hand-written Rate Limits API client**

Our internal tool calls Claude Platform's Rate Limits API over HTTP with Admin API credentials. The cases below run against a mock that imitates the organization list, the workspace list and the update endpoint, `POST /v1/organizations/workspaces/{workspace_id}/rate_limits/{rate_limit_id}`. The update endpoint isn't available on Claude Platform on AWS, so that platform is outside this plan's write tests.

**Listing**

- *No `limit` sent.* The mock returns all remaining entries with `next_page` equal to `null`. The client must stop after one request.
- *`limit=2` with five entries.* The mock returns a cursor in `next_page`. The client must pass it as `page` and keep looping until it holds all five entries.
- *Filters across pages.* A first call that includes `group_type` must be followed by calls that repeat the same filter alongside `page`.
- *Page size bounds.* The client permits only `limit` values from 1 through 1,000.
- *Both endpoints.* Every case above runs twice, because organization and workspace lists page the same way.

**Updating**

- *Malformed body.* The client expects a 400 and reports an invalid request.
- *Archived workspace.* The status is also 400, so the message must mention both causes.
- *Unknown workspace.* The client expects a 404.
- *Unusable group.* A `rate_limit_id` naming a group that the workspace can't use also gives a 404.
- *Duplicate send.* Sending an identical body twice must leave the same state, because each `limits` entry sets or clears an absolute value.
- *Interleaved edit.* The mock changes `tokens_per_day` between two sends of a request naming that type. The second send replaces the edit, and the tool must warn about this before an operator resends.